Disenrolling from Access Transparency deletes nothing from your organization's transparency log (beta), the signed, append-only record of Access Transparency events. The Compliance API keeps serving that log through the same endpoints under `/v1/compliance/transparency_log/`, so it is neither removed nor hidden when you stop using the feature. Should Access Transparency be enabled for the organization again at a later date, the existing log continues and a new one is not started.